Run `openssl rand -hex 32` a single time to produce the gateway key when you install the egress gateway, the sandbox proxy of self-hosted Claude Managed Agents, on Kubernetes. The output is written twice, unchanged: once into the `cma` namespace and once into `cma-server`. Holding it in a shell variable such as `GATEWAY_KEY` lets you pipe the same value into both `kubectl create secret generic` commands and unset it afterward. In each namespace, the value sits under `gateway-key` in a secret named `cma-egress-gateway-key`.